A prompt cache for a conversation thread on the Claude API does not survive a change to `output_config.format`, the field where JSON outputs take their schema. Sending a different format on a later turn invalidates any cache that the thread has. An assistant that classifies messages over many turns can avoid this particular invalidation by settling on one output format at the start and sending it unchanged each time.